**Where does my instruction to the agent go? I have a Claude Managed Agents `session` object in Python and see no obvious place to type the task.**

It goes in a user event, a message sent to the session that sets the agent working. With the Python SDK in the Managed Agents beta:

```python
client.beta.sessions.events.send(
    session.id,
    events=[
        {
            "type": "user.message",
            "content": [
                {"type": "text", "text": "List the files in the working directory."}
            ],
        },
    ],
)
```

Replace the `text` value with your own task. For future sessions, you can instead supply that first event in the create request through `initial_events` (`initialEvents` in Java and PHP, `InitialEvents` in C# and Go), which accepts up to 50 events. Amazon Bedrock users should expect most session samples to need changes.